**Timeline of a failed Zoom webhook delivery**

The webhook server example in the Zoom plugin (anthropics/knowledge-work-plugins repository, rest-api skill) states that Zoom automatically retries a failed webhook 3 times with exponential backoff, meaning that each wait is longer than the one before. The sequence runs as follows.

- **Initial failure.** Zoom sends an event and gets an HTTP status of 500 or above, or meets a network error such as connection refused or a timeout. Those outcomes qualify for a retry. A response in the 200-299 range (success), the 300-399 range (redirects) or the 400-499 range (client errors) starts no retry.
- **5 minutes after the initial failure.** Zoom makes its first retry.
- **20 minutes after the first retry.** The second retry follows.
- **60 minutes after the second retry.** The third and last retry is sent, 85 minutes in total after the initial failure.

A retry can bring back an event that the server has already processed. The plugin's example guards against this with an in-memory `Set` named `processedEvents` and an ID made from the event name, the `event_ts` value and the object's ID:

```javascript
const eventId = `${event}-${event_ts}-${payload.object?.id || ''}`;

if (processedEvents.has(eventId)) {
  console.log(`Duplicate event: ${eventId}`);
  return res.status(200).send();  // Still return 200
}

processedEvents.add(eventId);
```

When an ID is already in the set, the event is skipped, yet Zoom still receives a 200.

- **2 hours after the event was processed.** A timer drops the ID from the set:

```javascript
setTimeout(() => processedEvents.delete(eventId), 2 * 60 * 60 * 1000);
```